**Q: Why did Claude give me Chicago's weather in Fahrenheit but Madrid's in Celsius? And whose data is this?**

That is the intended behavior. Claude's weather display chooses the unit automatically from the location you ask about: US locations appear in Fahrenheit, and every other location appears in Celsius. Chicago is in the US and Madrid is not, which explains the difference between your two answers.

The weather data is powered by Google Maps, whose privacy policy is at https://policies.google.com/privacy. The visual weather display is available in Claude on web and desktop with web search enabled, and the iOS and Android apps provide weather information as text.